**Minimum Python package versions for the demo coding agent**

Running Claude agent sessions takes `claude-agent-sdk>=0.1.6`, and handling GitHub issues and pull requests takes `PyGithub>=2.8.1`. Calls to CloudWatch, SSM and Secrets Manager go through `boto3>=1.28.0`. Tracing is split across two packages: `opentelemetry-api>=1.20.0` propagates traces, and `aws-opentelemetry-distro`, listed with no version constraint, delivers to CloudWatch. All five appear in the `requirements.txt` of the archived repository anthropics/riv2025-long-horizon-coding-agent-demo.